What can a legal team at a Claude Enterprise organization collect when it reviews past use of Claude? It can retrieve users and projects, chats and session transcripts, files, and activity, which makes six kinds of data in total. All six are available for audit and export through the Compliance API, which the organization calls itself after the events have occurred.